Claude Tag Bundles received new API support in two versions of the Anthropic TypeScript SDK. Version 1.21.0, released on 2026-12-14, added read-only repositories to Bundles. Version 1.25.0, released on 2026-12-22, added support for Claude Tag Bundle credentials and domains, and also for creating Bundles and renaming them.